`anthropic_organization_user` is a data source of the Anthropic Terraform provider (beta), and `anthropic_organization_users` is its plural form. A configuration that uses either one causes members' names, emails, and roles to be written to Terraform state. State for organization resources contains no secrets. It does reveal which people and which service accounts can act in the organization.